**Credential created. Which part of the response do I actually need to save?**

For a `wag` credential (workload authorization grants, a request-only Claude Managed Agents beta), copy `issuer` from the `auth` object:

```json
{
  "type": "wag",
  "mcp_server_url": "https://mcp.example.com/mcp",
  "aud_tenant": null,
  "scope": "tickets:read",
  "issuer": "https://identity.anthropic.com/issuers/iss_abcdefghijklmnopqrstuv"
}
```

The other fields echo your input, with `aud_tenant` shown as `null` when unset. The issuer identifies your organization in every grant Anthropic signs, and all of your `wag` credentials share the same one. It's an identifier that doesn't open in a browser. Register the full URL with the MCP server's authorization server and give your agents access there; the exact place depends on the server, so check its documentation or admin settings.